**One thread needs you while the others keep working**

In a dynamic workflow run on Claude Managed Agents (beta), one thread can ask for a custom tool result, a confirmation or a self-hosted sandbox tool while its sibling threads are busy. The busy threads keep the session `running`, so no `session.status_idle` with `requires_action` announces the request. A client that waits for that idle leaves the call unanswered. The signal to use is on the primary thread's stream: the `agent.custom_tool_use`, `agent.tool_use` or `agent.mcp_tool_use` event itself.